**Who notices the hard case?**

A workload of mostly simple requests and a handful of tough ones invites a split: run everything on a cheaper model and get help only for the tough ones. The split depends on knowing which requests those are. An inexpensive signal can gate the consult; where none exists, spotting difficulty falls to the cheaper model itself, which is the risk to watch. On the Claude API this arrangement is the advisor tool on a cheaper driver model.